Second attempt, same result. The developer of a parking operator's dispute-reply drafter confirmed that Anthropic's setup file for her Amazon S3 bucket was deployed, called activate again, and still sees `already_registered`. She considers renaming the bucket while keeping the existing key and roles.

A new name alone isn't the fix. For External Storage, the customer-owned storage of Enterprise Frontier Safeguards (in beta), a persisting `already_registered` check on the Admin API activate request calls for a new bucket name with a key and roles of its own, registered as a new bucket. The same route applies from the start when no other Anthropic organization has used the AWS account.

Should the new bucket fail in the same way, she tells the Anthropic account team.